`session.status_idle` with `stop_reason: requires_action` tells the portal of the anthropics/commerce-agents merchant agent on Managed Agents that an `always_ask` tool, one that needs confirmation, is waiting. When the tool is `apply_change`, the change is already on a preview card. The operator's answer there becomes the portal's `user.tool_confirmation`, and the MCP server applies the change when that confirmation arrives. Because `save_memory` pauses in the same way, the portal has to dispatch on the tool name.